**`MISSING_DEPS` in the dependency-aware command**

`MISSING_DEPS` is the variable that collects absent tools in the dependency-aware example from the marketplace-considerations reference of the plugin-dev plugin's command-development skill. The example Claude Code slash command requires git, jq and node, and tests each one in a loop:

```bash
MISSING_DEPS=""

for tool in git jq node; do
  if ! command -v $tool > /dev/null; then
    MISSING_DEPS="$MISSING_DEPS $tool"
  fi
done
```

The command then checks `[ -n "$MISSING_DEPS" ]`. If the variable is not empty, it reports the missing dependencies, lists installation links for the tools and exits rather than continuing.